**Briefing for executives: your part in scaling AI**

This briefing summarizes recommendations from Anthropic's Enterprise AI Transformation Guide that bear on senior leaders.

**What you need to learn.** The guide holds that learning journeys should differ by audience. Executives are not expected to master prompt engineering. They need the strategic context to invest soundly and to grasp competitive implications. Managers have a different role, occupying the critical middle ground where strategy is translated into daily practice.

**How the specialist team should be built.** For centers of excellence, the teams dedicated to sustaining and expanding AI capabilities, the guide advises clear accountability and cross-functional representation as a guard against siloed thinking. Membership should cover data scientists (model performance and emerging capabilities), technical architects (system integration and data flows), and domain experts from every major function, who convert business needs into AI opportunities.

**What counts as return.** When judging return on investment (ROI), the guide ranks strategic benefits level with financial impact. It names three: new products reaching the market faster, better decisions from better data analysis, and higher employee satisfaction once tedious work is eliminated.

**What you should receive.** Under regular "wins reporting," executives get a monthly update on breakthrough applications, adoption metrics trending in the right direction, and the ROI calculations that justify continued investment.

**What employees should see.** The guide also calls for internal channels, with newsletters, all-hands segments and Slack channels as examples, that show staff what their peers have achieved. Its rationale: "Social proof drives adoption faster than top-down mandates."